**503 after `registering certificate`**

A 503 in the setup log of a Claude Enterprise MCP tunnel calls only for a later retry. Run setup again later, and use the same setup token as before, because this status doesn't require a new one. On a Helm install named `mcp-tunnel`, this command shows the log where the status appears:

```bash
kubectl -n mcp-tunnel logs job/mcp-tunnel-setup
```